**Does the compaction call also answer the user's last message?**

*Beginner question. The messages I send for summarizing end with a user turn. Will Claude reply to it and summarize in one go, saving me a call?*

It won't. A successful on-demand compaction response on the Claude API (beta `compact-2026-09-04`) contains one signed `compaction` block, which is the summary, and no other content. Its stop reason marks the success:

```json
"stop_reason": "compaction"
```

There is no reply for the user in it, and none is needed, because the compaction request repeats the `messages` of a request you already sent. When no summary could be written, the response is still a 200, but `content` is empty and `stop_reason` has another value, so check for the block before using it.